**Worked example: linking and bolding words in a Zoom meeting chat message**

A Windows app built on the Zoom Meeting SDK needs to send "Check out this website for more info" with a hyperlink on "this website" and bold on "Check". The link code comes from the Windows chat example in the partner-built Zoom plugin (Anthropic's knowledge-work-plugins repository), and the bold call is added here. `builder` is an `IChatMsgInfoBuilder`, the object that assembles an outgoing message.

Counting comes first. Style positions are 0-indexed and count characters, not bytes. "Check" fills positions 0 to 4, and "this website" fills positions 10 to 21. The plugin's code passes 10 and 22 for the link, and the same pattern gives 0 and 5 for the bold word.

```cpp
const wchar_t* content = L"Check out this website for more info";
builder->SetContent(content);

InsertLinkAttrs linkAttrs;
linkAttrs.insertLinkUrl = L"https://zoom.us";
builder->SetInsertLink(linkAttrs, 10, 22);

builder->SetBold(0, 5);
```

The text is a wide string because the plugin advises `wchar_t*` and `std::wstring` for proper Unicode support.

`SetBold(start, end)` takes only a range, as do `SetItalic(start, end)`, `SetUnderline(start, end)` and `SetStrikethrough(start, end)`, so any of them could replace the last line. The link call is different because `SetInsertLink(InsertLinkAttrs, start, end)` places an attributes argument before the range. Four more methods share that shape: `SetFontColor(FontColorAttrs, start, end)`, `SetBackgroundColor(BackgroundColorAttrs, start, end)`, `SetFontSize(FontSizeAttrs, start, end)` and `SetParagraph(ParagraphAttrs, start, end)`, the last of which sets the paragraph styles H1, H2 and H3.